# Hosting options for Claude models behind Claude Desktop on 3P with Microsoft Foundry

Claude Desktop on 3P (third-party) can use Claude models served through Microsoft Foundry. An IT administrator puts this in place in three stages: setting up Microsoft Foundry, picking an authentication approach for the organization, and configuring the app to use the Claude models on Microsoft Foundry.

During the first stage the administrator deploys, in the Microsoft Foundry portal for the resource, each Claude model that the organization intends to serve. Every deployment has a deployment name, and those names are the values that later go in the app's `inferenceModels` configuration key. Configuring the model deployment is also the moment when the hosting option is chosen. There are two.

**Hosted on Azure.** Inference runs in a service that Anthropic operates on Azure infrastructure. That service is not inside the customer's Azure tenant. Anthropic processes prompts and completions on Azure infrastructure and keeps retained content there, which includes content that Anthropic's safety systems flag for Anthropic to review. Operational data that holds no prompts or completions is stored elsewhere, on Anthropic's systems outside Azure. Safety classifier scores, identifiers, and usage and billing data are examples.

**Hosted on Anthropic.** Prompts and completions travel to Anthropic's own infrastructure, and inference happens there.

The two options differ in where inference runs, and they share an operator. In both cases Anthropic operates the Claude models and handles conversation data as an independent processor for Microsoft. Anthropic's data use terms apply to use of Claude through Microsoft Foundry whichever option is selected.